**Q: What would justify paying for Claude Fable 5.2 when Claude Opus 5.6 is half the price?**

Two situations. One is work that involves demanding reasoning or long-horizon agentic tasks, which is what Claude Fable 5.2 (`claude-fable-5-2`) is meant for. The other is evidence: you ran your evals on Claude Opus 5.6 at higher effort and the results still fell short. The price gap is exactly double, $8 per million input tokens and $40 per million output tokens on Fable 5.2 against $4 and $20 on Opus 5.6. Both are rated Moderate in comparative latency. Organizations on zero data retention should review the data retention requirements before adopting Claude Fable 5.2.